**Reading a thread's events as a list on Amazon Bedrock**

To get the events of a session thread as a list, a client of the beta Managed Agents API for Amazon Bedrock appends `/events` to the thread's path and sends a `GET`, filling in `session_id` and `thread_id`.

```
GET /anthropic/v1/sessions/{session_id}/threads/{thread_id}/events
```

Code that reads the response has to accept both `agent.tool_result` and `user.tool_result`, because a built-in tool call's result may take either form. The operation is named List Session Thread Events.